The `effort` key determines the number of tokens that Claude spends on a response in the Claude API. It is nested inside `output_config` on a `client.messages.create` call. This Python SDK request selects `medium`:

```python
client = anthropic.Anthropic()

response = client.messages.create(
    model="claude-opus-5-6",
    max_tokens=16000,
    output_config={"effort": "medium"},
    messages=[{"role": "user", "content": "Compare a monolith with microservices."}],
)
```

Changing the string value changes the level for that request, and the levels on offer depend on the model.